Samir inherits an email assistant from a colleague who named the automation scripts `helper`, `cleanup` and `task2`. He has to open each file to learn what it does, and he wants a naming rule before adding more.

The Actions Specification (v2) of the email-agent demo, in the anthropics/claude-agent-sdk-demos repository, recommends one. An action template is the user-specific pattern behind a one-click chat button, and its name should follow a specific verb-noun-context format. Three examples illustrate it:

```
forward-bugs-to-engineering
archive-old-newsletters
summarize-ceo-weekly-updates
```

In the first name, the verb is "forward", the noun is "bugs" and the context is "to engineering". Samir applies the format to his TypeScript files in `agent/custom_scripts/actions/`. The script called `cleanup` turns out to archive newsletters older than 30 days, so it becomes `archive-old-newsletters.ts`, and the folder listing now says what each template does.